The code map template of the playground skill, in Anthropic's Playground plugin, tells the builder of an architecture diagram to define 3-5 connection types, each with a distinct visual style. For arrowheads it calls for SVG `<marker>` elements. Its example is a blue polygon inside a marker set to `orient="auto"`:

```html
<marker id="arrowhead-blue" markerWidth="8" markerHeight="6" refX="7" refY="3" orient="auto">
  <polygon points="0 0, 8 3, 0 6" fill="#3b82f6"/>
</marker>
```